A buyer's analyst is studying two companies. One closed a plant once, and the other books severance and reorganization costs every single year. Both sellers want those costs ignored when earnings are measured. The datapack-builder skill in the investment-banking plugin of Anthropic's financial-services GitHub repository treats the two cases differently.

Restructuring charges are added back to EBITDA (earnings before interest, taxes, depreciation and amortization) only if they are truly non-recurring, such as a facility closure or one-time severance. They are not added back if the company restructures every year, so the second company's costs stay in. Where an add-back is made, its specific nature and the rationale for non-recurrence must be documented. The skill's example wording is: "2023 restructuring: $3.0M facility closure, documented in source materials, one-time event".